**`permission_mode` and `permission_prompt_tool_name` (Python Agent SDK)**

`permission_mode` and `permission_prompt_tool_name` are two permission settings on `ClaudeAgentOptions` in the Claude Agent SDK for Python. `permission_mode`, typed `PermissionMode | None`, sets the permission mode for tool usage. `permission_prompt_tool_name`, typed `str | None`, gives the name of the MCP (Model Context Protocol) tool used for permission prompts. Each has the default `None`.

```python
from claude_agent_sdk import ClaudeAgentOptions

options = ClaudeAgentOptions(permission_mode="acceptEdits")
```